# Which counts can be trusted over a date range?

The Claude API's List User Activity endpoint (`GET /v1/organizations/analytics/users`, Claude Enterprise plan, `read:analytics` scope) can report one `date` or a window from `starting_date` to an exclusive `ending_date`. The window form is date-range mode. This guide covers `chat_cowork_unified_metrics`, which holds activity recorded with Chat and Cowork unified (Cowork's features inside claude.ai chat) turned on, and `claude_tag_metrics`, which holds Claude Tag activity in Slack by a user with a linked Claude account. The first object is omitted where the mode is unavailable, the second on deployments without Claude Tag reporting.

**When the report needs an exact figure,** use the creation counts: `chat.distinct_projects_created_count` and `sessions.artifacts_created_count`. A project or artifact is created on exactly one day, so daily counts never overlap, and adding them across the window yields the exact number of distinct creations.

**When a small error is acceptable,** these distinct counts work. They are approximate in date-range mode, with a typical error below 2%, and they are null on aggregated rows where a distinct count cannot be computed.

| Part | Approximate fields |
|---|---|
| `chat` | `distinct_files_uploaded_count`, `distinct_projects_used_count`, `distinct_skills_used_count` |
| `sessions` | `distinct_connectors_used_count`, `distinct_plugins_used_count`, `distinct_session_count`, `distinct_skills_used_count`, `sessions_with_file_edits_count` |

**When the question is how many days someone used Claude Tag,** read `claude_tag_metrics.active_day_count`. A single day gives 1 if the user was active in Claude Tag in Slack and 0 if not. Date-range mode sums those values into a number of active days. On a row grouped with `group_by[]`, the value is the total of each member's active days. The field can also be null.